The claude-md-improver skill, included in Anthropic's CLAUDE.md Management plugin, lists eight recommended sections for a CLAUDE.md file, the document that gives Claude Code context about a project. They are Commands, Architecture, Key Files, Code Style, Environment, Testing, Gotchas and Workflow. The skill attaches a condition to the list, "use only what's relevant", so a given file need not contain all eight.